**When MCP sampling is most valuable: public servers**

Sampling, the Model Context Protocol (MCP) feature where a server asks the connected client to call Claude for it, is most valuable for publicly accessible MCP servers. It keeps random users from generating unlimited text at the server owner's expense. Each client pays for its own AI usage, and each client still benefits from the functionality that the server offers.